**Q: I suspect swapping a Zoom Classic scope for Granular isn't one-to-one, and that I may need several new scopes to replace a single old one. Am I right?**

Yes. A single Classic scope can correspond to several Granular scopes, Zoom's newer and more specific type. The OAuth skill of the partner-built Zoom plugin, in Anthropic's knowledge-work-plugins repository, shows this with two meeting examples.

The Classic scope `meeting:read` is equivalent to `meeting:read:meeting:user` plus `meeting:read:list_meetings:user`.

For `meeting:write:admin`, the equivalent is `meeting:write:meeting:admin` plus `meeting:write:settings:admin` and more. The skill ends that second mapping with "+ more", so those two Granular scopes are only part of what the Classic one covers.